# Troubleshooting: Claude Desktop on 3P does not use the Bedrock base URL

**Symptom.** Claude Desktop on 3P (third-party inference) uses the Bedrock Mantle provider. A bootstrap server, which delivers configuration values to the app from the address in `bootstrapUrl`, supplies `inferenceBedrockBaseUrl`, but the value does not take effect.

**Expected behavior.** With a base URL in effect, the app reaches that URL's host. Without one, it reaches `bedrock-mantle.<region>.api.aws`. The host is included automatically in the **Egress** section of the in-app configuration window.

**Check 1: approval.** A bootstrap-delivered value for this key applies only after the user approves it, unless machine-scoped device management set the bootstrap server's address. The `trustBootstrapDelivery` key overrides that default.

**Check 2: origin.** The key is origin-pinned. Claude Desktop drops a bootstrap-delivered URL that does not share the origin of `bootstrapUrl`. Setting `bootstrapOidc` lifts this limit.

**Check 3: format and version.** `inferenceBedrockBaseUrl` is a string key available since version 1.2581.0, intended for VPC endpoints or gateway proxies. It takes `https://`, the host and any path that the host needs. Amazon's Bedrock Mantle hosts need `/anthropic`.

**Alternative delivery.** A value set in an MDM (mobile device management) profile, the local configuration file or the Enterprise Admin Console needs no approval and is not subject to the origin limit.

**Related note.** If the goal was a FIPS endpoint, the `.api.aws` zone has no such variant.